**Q: I spotted a FORMS.md while browsing Anthropic's Agent SDK demos. What is it for?**

That file is part of the pdf skill in the research-agent demo of the GitHub repository anthropics/claude-agent-sdk-demos, at the path `research-agent/.claude/skills/pdf/FORMS.md`. It lays out a procedure for Claude to follow when filling out a PDF form, with one set of instructions for PDFs that have fillable form fields and another for PDFs that don't. Order matters in this procedure. The file opens with the warning "CRITICAL: You MUST complete these steps in order. Do not skip ahead to writing code." Claude is therefore told to work through the listed checks and scripts one after another instead of starting with its own form-filling code.